**Asking an agent to do something and reading what follows (Ruby SDK)**

You have a Claude Managed Agents (beta) session and want to give it a task and observe the result. Anything that happens before your connection exists is absent from the live stream, so the connection has to be in place ahead of the prompt. In Ruby, that connection comes from `client.beta.sessions.events.stream_events`. The prompt follows through `send_`, spelled with a trailing underscore, and iteration comes last.

```ruby
stream = client.beta.sessions.events.stream_events(session.id) # 1. open
client.beta.sessions.events.send_(                             # 2. prompt
  session.id,
  events: [{type: "user.message", content: [{type: "text", text: "Review the auth module"}]}]
)
stream.each do |event|                                         # 3. read
  puts "#{event.type}: #{event.id}"
end
```